**Controlling permission modes in Code sessions**

Among the limits that an administrator can choose for Code sessions in Claude Desktop on third-party (3P) are the permission modes offered in Code, the app's embedded Claude Code interface. Auto mode can be configured. Bypass permissions mode can be taken away entirely, and an administrator who doesn't want it available does so with the key `disableBypassPermissionsMode`.